Thirty days in organizations with HIPAA readiness enabled, 6 years by default, or the length of a finite custom conversation retention period where the organization has set one: these spans govern Compliance API transcripts of sessions that run on users' machines. A custom period shorter than 6 years still takes effect, and raising it afterward recovers nothing that has already expired. Anything needed beyond the period has to be exported in time. These records are called local session transcripts.